**Q: I figure `rds-global-bundle.pem` should stay out of git in our Claude apps gateway AWS setup. Am I right, and what is it for?**

A: You are right. The file is the RDS CA bundle, and AWS rotates it, so the guidance in the anthropics/claude-code AWS example is to download it when it is absent and not commit it. It gets baked into the gateway image, where it serves as the trust anchor for the database connection string's `sslmode=verify-full`.

From the example's `terraform` directory, fetch it before building the image:

```bash
curl -fL --proto '=https' -o ../rds-global-bundle.pem \
  https://truststore.pki.rds.amazonaws.com/global/global-bundle.pem
```